Drone survey processing takes a long time, so a land-mapping startup appends finished reports to the system prompt of its Claude API agent, or sometimes pastes them in as user text. The reports include notes typed by outside pilots.

Tool output belongs in `tool_result` blocks rather than in `system` prompts or plain user `text` blocks. It can carry text from sources outside the startup's control, and that text might contain instructions meant to redirect Claude.

With async tools, where Claude keeps working and a result can appear well after its call, the untrusted label covers everything: the first result of the survey call, its late result, and the output of every other tool while the survey is running. This practice lowers the risk of prompt injection but doesn't remove it, so risky steps still need checks in the startup's own code.